**Writing patterns in skill-creator**

The writing patterns of the skill-creator skill (anthropics/claude-plugins-official) cover three things. Instructions in a skill should preferably use the imperative form. Output formats can be defined with an explicit template:

```markdown
## Report structure
ALWAYS use this exact template:
# [Title]
## Executive summary
## Key findings
## Recommendations
```

Examples are useful to include and can be formatted as Input/Output pairs, although the guide suggests deviating a little from that format if the words "Input" and "Output" appear in the examples themselves.